`SDKERR_UNINITIALIZE` (7) is the Zoom Windows Meeting SDK's global error for using the SDK before it is initialized, and `SDKERR_UNAUTHENTICATION` (8) is the matching error for using it before it is authorized. The Zoom plugin's troubleshooting guide also lists `SDKERR_NO_PERMISSION` (12) for no permission, `SDKERR_UNKNOWN` (13) for an unknown error and `SDKERR_INTERNAL_ERROR` (15) for an SDK internal error. `SDKERR_OTHER_SDK_INSTANCE_RUNNING` (14) says that another SDK instance is in progress, while `SDKERR_TOO_FREQUENT_CALL` (18) says that API calls are too frequent.